**An error after clicking Send request**

Needing more capacity for a furniture assembly help bot, an engineer completes the higher-limits form in the Claude Console and gets an error on sending.

On Claude Models on Google Cloud (Anthropic managed), the Claude API run by Anthropic and reached through a Google Cloud project, the form is closed to an organization that has any of these:

- HIPAA readiness enabled
- A zero data retention (ZDR) arrangement
- Customer-managed encryption keys (CMEK) turned on

Such an organization sees either **Contact sales** on the **Rate limits** page or an error when the request is sent. If one of these settings applies, the engineer should take the request to the organization's Anthropic account representative or to sales at https://claude.com/contact-sales. That route isn't reserved for these cases: any other organization can also contact its account representative or sales.